Whether `initial_events` contains anything determines how a Claude Managed Agents (beta) session begins. This optional array lists events to send to the session at creation. With at least one event in it, the agent loop starts during the create call, and the session is created directly in the `running` status without any further request. Passing an empty list has the same effect as leaving the field out.